**The `namespace:action` format in Claude Code**

`namespace:action` is the naming pattern for keybinding actions in Claude Code, the operations that keystrokes are mapped to in `~/.claude/keybindings.json`. In `chat:submit`, which sends a message, the namespace is `chat`. In `app:toggleTodos`, which shows the task list, it is `app`. Each context, meaning a place in the app where bindings apply, has its own specific set of available actions.